**Our egress rules permit HTTPS, which I figured covers everything an MCP tunnel on Claude Platform needs. Yet cloudflared never reaches the other side. Did I miss a port?**

Probably, yes. In an MCP tunnel stack (currently in research preview), cloudflared connects outward to the tunnel edge on port 7844, over TCP and UDP. A firewall that blocks outbound TCP/UDP on 7844 is one of the common reasons a tunnel fails to connect, so add an egress rule for that port covering both protocols.

If port 7844 is open and the tunnel still stays down, read the cloudflared logs and check the other frequent cause: a `TUNNEL_TOKEN` that is missing, expired, or incorrectly copied.